`/effort` is the Claude Code command for tuning speed against intelligence by choosing an effort level. Version 2.1.111 of Claude Code changed what happens when the command is called without arguments: it opens an interactive slider. The arrow keys move between the levels on the slider, and pressing Enter confirms the selection.

```
/effort
```